Commands a developer types at the `!` prompt, and commands that match the developer's own `excludedCommands` entries, aren't sandboxed under Claude Code's HIPAA settings example. Otherwise, Bash commands run by Claude start in the sandbox, where they can't see credential files or credential variables and reach only hosts listed by managed settings. If the sandbox fails to start, Claude Code (local mode) exits at startup. These rules come from the `sandbox` block of `settings-hipaa.json` in the anthropics/claude-code repository.